A database administrator at a research lab is asked to create a table for well-by-well assay results, including dilutions and calculated concentrations. He needs the full list of fields first.

The flattening guide of the instrument-data-to-allotrope skill, part of the Bio-Research plugin in Anthropic's knowledge-work-plugins repository, defines a standard column set for plate reader / ELISA data flattened from ASM (hierarchical JSON) to CSV:

```
plate_id, well_position, sample_type, sample_id, absorbance, absorbance_unit,
concentration, concentration_unit, dilution_factor, cv_percent,
analyst, measurement_datetime, instrument_serial_number
```

That makes thirteen columns. `plate_id` and `well_position` locate the reading, and `sample_type` and `sample_id` describe the sample. Both `absorbance` and `concentration` have their own `_unit` column, followed by `dilution_factor` and `cv_percent`. The metadata columns `analyst`, `measurement_datetime` and `instrument_serial_number` repeat on every row, since the guide makes each measurement one row.